**Case study: the unlinked user who came back**

A forum lets members sign in with Claude, a Beta Service whose behavior can change. An administrator decides to remove a spammer and ends the member's sign-in connection, the record of the lasting link between the forum and the member's Claude account.

**What the administrator did.** Holding the Admin role, she opened the forum's OAuth app in the Claude Console, found the member's `sub` (an ID token claim) on the **User events** tab, and copied the most recent **Connection ID**. On the **Overview** tab she located the row with that ID, chose **Unlink** from the row's menu, and confirmed. Had the ID been missing, the Console route would have been closed, and the fallback is asking the user to unlink on claude.ai.

**What happened to the tokens.** The refresh token stopped working at once. The access token stopped within a few minutes. The ID token was unaffected and stayed valid until it expired, 10 minutes after issue.

**The surprise.** The next morning the member signed in again, approved offline access, and the app was linked through a new connection. The `sub` was identical to the earlier one.

**Why.** Unlinking ends a connection; it doesn't block a person. Picking another route wouldn't have changed anything. The forum could have called `https://auth.claude.com/v1/oauth/revoke` with the member's newest refresh token, or the member could have unlinked on claude.ai, and the token effects would have been the same. None of the three routes can be undone, and none prevents a later sign-in.

**The fix.** The forum added the member's `sub` to its own block list and now checks that list at sign-in. This works because unlinking never changes the `sub`.